Kwame, a QA lead, writes test plans in the team wiki and then retypes the headings, lists and tables into ticket descriptions. He would like to move the content across without rebuilding it each time.

Confluence and Jira share a set of building blocks that makes this possible. Confluence's ADF format, requested as `atlas_doc_format`, uses the same node types as Jira descriptions, including `doc`, `paragraph`, `heading`, `bulletList`, `codeBlock`, `table` and `panel`. For that reason, says the confluence-api skill's endpoint reference in Anthropic's claude-tag-plugins repository, content can round-trip between the two products.

On the Confluence side, Kwame requests the page in that format and parses the value again, because it arrives as a JSON string:

```
GET /api/v2/pages/12345?body-format=atlas_doc_format
```

```
jq '.body.atlas_doc_format.value | fromjson'
```